A freelance developer named Tomás wrote a helper routine that he uses in client work. He would like to offer it to Anthropic's claude-tag-plugins project, but he worries that signing the paperwork means he can never use the routine again.

The project's Individual Contributor License Agreement (CLA) v2.2 addresses this worry. It says: "It does not change your rights to use your own Contributions for any other purpose." It also describes itself as being for the protection of the Contributor as well as the protection of Anthropic and its users.

Tomás does grant a license, both to Anthropic and to recipients of software that Anthropic distributes. Except for that license, he reserves all right, title, and interest in his Contributions. The agreement therefore leaves him free to keep using the routine in his own projects.